Luca, a communications specialist, looks after how automated posts appear in his company's Slack. He wants to know what heading a morning briefing will carry and what request sets the agent working.

Both are in the body of `agents/daily-brief/deployment.md` in the daily-brief quickstart of the `anthropics/claude-quickstarts` repository, a Claude Managed Agents scheduled deployment. The text below the YAML frontmatter is sent as the first message of every run:

```text
Write today's brief.
The reader's time zone is America/New_York. Work out every date in that zone.
Follow your run steps in order. Today's edition is titled "Daily brief, <weekday> <month> <day>".
```

The message tells the agent to write today's brief and to follow its run steps in order. It also gives the title template "Daily brief, <weekday> <month> <day>", whose three placeholders stand for the date, worked out in the America/New_York zone.